Implicit disabling combinations are the first of two finding classes in the Configuration Interaction Audit, stage 3 of the attack-surface-analysis skill in the Claude Security plugin for Claude Code. Such a combination is an assignment of two or more options, none of which is a self-describing disable switch for the affected feature. Under that assignment, a security-relevant feature does not run, is bypassed by an alternate path, or runs vacuously, meaning the check executes but is made trivially true.